**Q: Claude Cowork gave me a decent first pattern consistency audit. What can I add to make the next draft more useful?**

Two additions help. First, ask for a consolidation plan by adding this line to your prompt:

```
if I should reuse one, list which other surfaces should migrate to it too
```

The audit, which compares existing surfaces and recommends a pattern to reuse, then becomes a design-system roadmap item. Second, drop in a screenshot of the destination, meaning the place where the pattern is going. With that screenshot, Claude weighs how well each candidate fits the new location and doesn't rely on precedent alone.